**Planning two changes on the Claude API: switch to adaptive thinking, and upgrade from Claude Opus 4.6 to Claude Opus 5.6. Does the order affect how much of a safety net we have?**

It does. Claude Opus 4.6 and Claude Sonnet 4.6 accept two values for `thinking.type`: `"adaptive"`, whose depth comes from `output_config.effort`, and the deprecated `"enabled"`, which uses a fixed `budget_tokens` amount. If you adopt adaptive thinking while still on Claude Opus 4.6, you can return to `budget_tokens` should the results disappoint, restoring it between turns at the cost of a prompt cache miss on the next request. Once you run on Claude Opus 5.6 or any other Claude 4.7 or later model, `"enabled"` produces a 400 error and the fallback is gone.